A mainframe specialist sees the trial compile of her COBOL program fail, and she also knows the full system can't run on her workstation at all. She asks whether the modernization is doomed. The `modernize-preflight` command in Anthropic's code-modernization plugin calls a failed smoke test (its trial compile and build on the real code) its most valuable output. Claude is told to report the actual error and diagnose it: a missing copybook or include path, a missing dialect flag, or a dependency the standard feed cannot resolve.

The second problem is treated differently. Level 2 of the test builds one whole small project. When that is impossible, because there is no build system or it is a mainframe stack with no local runtime, the command counts it as a fact, not a failure. Checking that old and new code are equivalent then falls back to recorded traces.